An agent for a craft brewery's batch-planning tool writes a fermentation schedule in the morning. By the afternoon, the same session can no longer find it. The developer suspects a bug in the prompt, but the cause is the version: the tool runs self-hosted Claude Managed Agents on Docker Compose and was rolled back to 0.16.x.

Releases 0.16.x and earlier don't mount session volumes, the on-disk storage for a session's files. As a result, anything newly written to `/workspace`, the session's file directory, lasts only until the sandbox stops. The morning's schedule went away with the sandbox that it was written in.

While the brewery tool stays on 0.16.x or earlier, the developer should treat `/workspace` as temporary and get any needed file out before the sandbox stops. Files from before the rollback are a separate case: their volumes remain on disk and can be copied.